An `mcp_toolset` entry's `default_config.permission_policy` covers the tools of its MCP server in Claude Managed Agents (beta), and the coverage extends to tools that the server adds later. Reserve `always_allow`, which runs calls without a check, for a server that you trust. This Python entry makes calls to the server's tools wait for your approval:

```python
{
    "type": "mcp_toolset",
    "mcp_server_name": "github",
    "default_config": {"permission_policy": {"type": "always_ask"}},
}
```